**Besides the Compliance API, is there another way to observe Cowork and Claude Code activity, and which should I pick for transcripts?**

Two OpenTelemetry-based alternatives exist, one per product: Cowork's OpenTelemetry logging and Claude Code monitoring. For retrieving session content, Anthropic recommends the Compliance API.

The delivery differs. With the Compliance API session endpoints, you pull data by querying over HTTPS with a Compliance Access Key that has the `read:compliance_user_data` scope, and Anthropic hosts the infrastructure. With OpenTelemetry logging, data is pushed to your OTLP collector, and you run the collector and storage. The session endpoints are available only to Claude Enterprise organizations, and their coverage is stable for both Cowork and Claude Code.